Three reviewer spawns handle a modest code change, but a change across many files outgrows them. A lead agent in a Claude Managed Agents (beta) multiagent session can be told where that boundary lies. Below it, the lead spawns its reviewers directly. Once the touched files exceed what three reviewers can cover, it starts a workflow run in which every file is assigned to a concurrency reviewer. The place to state the cutover is the lead's `system` prompt, in plain language.